Work on AEO and Google AI Overviews can involve diagnosing visibility, writing answer-first content, supplying original proof and checking attribution. It can also involve inclusion and preview controls, Search Console AI reporting, query groups, analytics and editorial experiments. Each of these areas is named in the Claude marketplace listing as a topic of the Agent Skills in Automations.app's AEO & AI Overview Optimizer plugin.